# Self-check exercises: configuring Claude Managed Agents

Each exercise concerns Claude Managed Agents used from the Anthropic TypeScript SDK, where the methods are under `client.beta`. An agent is the stored configuration, and a session is a run that refers to it.

**1. One session needs a different system prompt from all the others. Is a new agent necessary?**

No. `system`, like `model` and `tools`, is set on the agent, but a session can replace these values for itself alone through the `agent_with_overrides` form of its `agent` field.

**2. A web server handles 200 requests, each starting a session with the same configuration. How many `agents.create` calls should those requests make?**

None. Agents are persistent, reusable and versioned. The agent is created once in setup, its ID is stored, and each `sessions.create` receives that ID.

**3. A user asks for "a general helper agent". Which of these settings should change?**

```typescript
{
  type: "agent_toolset_20260401",
  default_config: { enabled: true, permission_policy: { type: "auto" } },
  configs: [
    { name: "web_fetch", enabled: false },
    { name: "web_search", enabled: false },
  ],
}
```

Neither web setting should. `default_config` gives the toolset its default `enabled` and `permission_policy` values, and the `configs` entries switch individual tools by name. An open-ended job leaves `web_fetch` and `web_search` off, and the user is told how to turn them on. They become `enabled: true` only for a job whose description needs the web.

**4. Under the `auto` policy shown above, a tool call pauses in a run that no person is following. What should the application's event-streaming loop reply?**

It should reply `deny`. The `auto` policy lets a call wait for approval, and that loop supplies the answer. A loop that replies `allow` to every paused call is never acceptable.